**Q: Claude Desktop runs built-in web searches without asking anyone. How do I force a prompt every time, including in Auto mode?**

That is the default in Claude Desktop on third-party (3P): in the Claude tab, Claude runs each search through the built-in `websearch` server without an approval prompt, and no `toolPolicy` is needed for it.

Two settings make the app ask before every search, Auto mode included. One is to set `web_search` to `"ask"` in the `toolPolicy` of the `websearch` entry in `managedMcpServers`:

```json
"toolPolicy": { "web_search": "ask" }
```

The other is to set `WebSearch` to `"ask"` in `builtinToolPolicy`. Use either one if your users must read each query before it leaves the device.